**Saving call state before a disconnect**

Two things are worth writing to storage that survives the client itself: a tool call's ID, saved ahead of starting the tool, and the call's result, saved ahead of sending it. A client for a Claude Managed Agents (beta) session with async tools needs them because its connection isn't permanent. Drops happen, and several minutes without any event can lead the server to close it without reporting an error. With the records in place, the client reconnects to the session after losing its event stream.